An animation studio's render-scripting agent executes its commands on the studio's own machines, while Anthropic operates everything else. The developer goes looking on those machines for the stored conversation history and wonders who actually holds it.

This arrangement is Claude Managed Agents with self-hosted sandboxes: you host only the sandboxes, and Anthropic runs the rest. Whenever Anthropic runs Claude Managed Agents, including in this arrangement, Anthropic stores the session transcripts until you delete them. A legacy zero data retention (Legacy ZDR) arrangement doesn't cover these transcripts.

To remove old transcripts, the developer has to delete them. To store transcripts himself, he needs self-hosted Claude Managed Agents, where the studio runs the server, its database, and the sandboxes; access is requested through the Anthropic account team. Model calls there still carry the conversation to the inference provider.